Claude's reply arriving normally leaves one question unanswered: did the end-customer identifier on the request correspond to a profile you own? Neither Claude Models on Google Cloud (Google managed) nor Amazon Bedrock settles that through a successful response. Your own code therefore has to control what it sends. Draw the identifier, called a user profile ID, only from the set of user profiles you created, and attach it only in Google Cloud projects and AWS accounts that you have already linked to the Anthropic organization holding those profiles.